# Troubleshooting Claude Desktop restarts after an admin-installed update

These entries apply when `disableAutoUpdates` is on and an administrator installs a newer Claude Desktop version while the app is open.

**No restart notice shows on Windows.** The sidebar notice covers MSIX package installs. The Microsoft Store version and the .exe installer are not covered.

**The notice shows, but Claude never restarts.** Automatic restart comes from `installedUpdateEnforcementEnabled` (boolean, since 3.6556.1). In third-party deployments it is off unless you set it. Elsewhere, an unset value follows Anthropic's rollout, and `false` keeps it off.

**The restart is on, but late.** The wait, set by `installedUpdateEnforcementHours`, counts only hours when the app is open and the device is awake. The restart also holds while Claude is in the middle of a task on the device. On macOS with no number set, it waits up to 72 hours while the keychain is locked.

**Some Wayland devices never restart.** An unset `installedUpdateEnforcementHours` waits for the device to be idle, and some Wayland sessions report no idle time. Set a number from 1 to 72 for those systems.

**Claude closed and did not come back.** On Windows, Claude may not reopen after the enforced restart. On macOS outside third-party deployments, it closes rather than restarting when the keychain is locked and the device is locked or idle. Scheduled tasks and background work stop until a user opens the app.

**Another user's task ended.** On a Windows device with several signed-in users, the switch to the newer version may end their tasks.